The head of a regulatory department is reviewing which Claude add-ons suit her staff, who spend hours gathering requirements by hand before each decision. She needs to know who a given tool is meant for and what its maker says it achieves. The Cortellis CMC Intelligence connector for Claude, powered by Clarivate's Cortellis CMC Intelligence, is designed for life sciences and regulatory teams, which matches her department. Its Claude marketplace listing states that the connector delivers fast, transparent and compliant insights. The listing names three benefits for users: accelerating research, reducing manual effort and making better-informed decisions. These benefits are the listing's own claims about the connector, which links Claude to Clarivate's human-curated global regulatory CMC content.